**How much can I send to Claude Mythos 5.1, how long can its reply be, and can it handle screenshots?**

Claude Mythos 5.1 has a context window of 1M tokens. A single response can run to 128K tokens, which is the output limit on the synchronous Messages API. Screenshots are fine as input, since the model accepts both text and images. Its output is text only, so it can describe or analyze a picture you send but won't return an image. These specifications match Claude Fable 5.1, which is the same model; Claude Mythos 5.1 is the version limited to organizations verified by Anthropic.